**Q: Our machine tokens identify the caller with a custom `client_id` claim and have no `sub`. Is that acceptable for Workload Identity Federation on the Claude API?**

Not as they stand. The `assertion`, which is the identity provider's JWT sent to `POST /v1/oauth/token`, must contain three claims: `sub` (the subject), `iat` (issued-at time) and `exp` (expiry time). A token missing `sub` fails verification, whatever other claims it carries. Configure your provider to add a subject. You can keep `client_id` too, and a federation rule can require its exact value through the `claims` matcher if it is a top-level string.

While you are changing the token's contents, watch its size. Anthropic accepts an assertion of at most 16 KiB.